`easel` is a built-in Claude Code mod, meaning a plugin that ships inside Claude Code with its behaviour in a hooks module. It draws charts in the transcript, and it does so in two ways. Claude gets a chart tool from it, and MCP results that are metrics over time get automatic charts placed under them.